**Deleting a Slack workspace's Claude Tag records**

To have Anthropic delete a Slack workspace's Claude Tag sessions, transcripts (members' direct-message conversations included), and channel, workspace, and direct-message memory, an Owner disconnects the workspace. That step also removes channel routines, artifacts published from the channels, scopes with their instructions and bundle bindings, and the links between members' Slack and Claude accounts. Two exceptions apply. The deletion can be canceled if the workspace is paired again with the same organization within a few minutes. Account links also survive on Enterprise Grid for as long as a sibling workspace or the Grid remains connected to the organization.